# One afternoon on Claude Platform on AWS: a setup log

A team on Claude Platform on AWS wanted a customer-managed encryption key (CMEK) on its `staging` workspace. The company doesn't offer Enterprise Frontier Safeguards to customers, and Anthropic had already approved it for Access Transparency, which records views of covered content by Anthropic personnel.

**13:10** The Compliance API needs to be on before the key is attached, or Anthropic can refuse the key. Signed in to the Claude Console from the AWS Console with the Admin role.

**13:20** Opened the Compliance page at https://platform.claude.com/data-controls/compliance. Our IAM policy didn't allow `UpdateComplianceSettings`, which the **Compliance API** toggle requires. Asked for it.

**14:05** Policy updated. Turned the toggle on.

**14:30** Attached the key to `staging`. Told the team that this turns on Access Transparency for `staging` alone. The key does nothing for `production`, because on this platform, as on Claude Platform and Claude Models on Google Cloud (Anthropic managed), the effect is limited to the workspace that receives the key. A different case would come first for an organization offering Enterprise Frontier Safeguards to its customers.

**14:50** Needed a second permission. Reading the Activity Feed, where the events arrive, depends on `ListComplianceActivities`, a separate action from the one for the toggle.

**15:15** Permission added. For next time: the `AnthropicFullAccess` policy includes both `UpdateComplianceSettings` and `ListComplianceActivities`.